Each screen of the Linked billing approval page on `auth.claude.com` has two things in common with the others: it displays the name of the developer's app, and it includes a **Cancel** button. That holds for **Select an organization**, **How it works**, **Set a monthly spend limit** and the last screen. Linked billing is a Claude API beta in which a customer approves having their Claude organization pay for the app's usage.